Some jobs in a marine ecology group are small enough for a laptop, while others need the university's shared supercomputer. The group's bioinformatician asks whether an AI research tool would force all of that code to run in one place.

Claude Science, which users access directly through Claude, lets her choose. Its code execution tools can be configured to run isolated on a local computer, in Anthropic's cloud, on a lab Linux box, on an HPC (high-performance computing) login node, or on the user's own compute cluster. For her group, that means Claude Science can be set up against the laptop, the Linux machine in the lab or the university cluster, with Anthropic's cloud as another option.